Moving apps to a newer model before retirement was the instruction Anthropic gave API users on November 23, 2026. That day's changelog entry marked a model as deprecated, a status that comes ahead of its retirement, and asked anyone whose apps still called it to switch away first. The model in question was Claude Opus 4.5.